**`tool_choice` when it is omitted**

`tool_choice` is the Claude Messages API parameter that sets whether Claude calls a tool, and its default depends on the request. With tools provided, the default is `auto`: Claude determines whether to call one or reply directly. With no tools provided, the default is `none`. The Python request below defines a tool and omits the parameter, so it runs as `auto`.

```python
client = anthropic.Anthropic()

response = client.messages.create(
    model="claude-opus-5-6",
    max_tokens=1024,
    tools=[
        {
            "name": "get_weather",
            "description": "Get the current weather in a given location",
            "input_schema": {
                "type": "object",
                "properties": {"location": {"type": "string"}},
                "required": ["location"],
            },
        }
    ],
    messages=[{"role": "user", "content": "What's the weather like in San Francisco?"}],
)
```